**Counting twice for a better total**

A more reliable object count from an image comes from telling Claude how to count. The text sent with the image in a Claude API message can first have Claude identify every marble individually and give each one a number. It can then require a check that uses another approach, beginning at the bottom-left corner and moving row by row, left to right. Supplying a methodology like this is called step-by-step analysis.